Besides reading media, a client connected to a Zoom meeting, webinar or Video SDK stream has a recurring duty: whenever it gets a message whose `msg_type` is 12, it sends back one whose `msg_type` is 13. This 12-to-13 exchange is the RTMS heartbeat, labeled a keep alive request in the example code. The partner-built Zoom plugin for Claude places it in the RTMS lifecycle right after the step of receiving media data.